**Q: My understanding is that the Airwallex Developer MCP server is basically a docs lookup for Claude and nothing more. Right?**

That undersells it. The Airwallex Developer Model Context Protocol (MCP) server, listed in the Claude marketplace, brings three kinds of resources directly to Claude: Airwallex documentation, API references, and sandbox testing tools. Documentation search is one part, but the sandbox testing tools mean Claude can also help you exercise an integration, for example with tools such as `simulate_transfer_result` and `simulate_create_deposit`. Its stated purpose is to help developers integrate with Airwallex capabilities.